An operations lead at a retailer has seasonal analysts who finish in January and come back in autumn. She wants to pause their access to Claude, but she worries that keeping their names on the member list will use up the seats the company paid for.

It won't. On a Claude Enterprise plan, a member whose **Tier** is set to "No seat assigned" in Organization settings > Members is not counted toward the organization's seat limit. The analysts still belong to the organization, so nobody has to remove them. The trade-off is that they cannot use Claude at all in that state. Access comes back only once someone assigns them a seat again, by selecting "Enterprise seat" in the same dropdown.